A graduate student signed up for Claude on a personal plan to get help with his thesis figures. A week later, in a brand-new chat, Claude mentions his zebrafish model without being told about it. He never switched anything on and is puzzled about how the detail got there.

The likely explanation is Claude's memory, the notes Claude keeps on what a user says and carries into later chats. On personal plans, memory is on by default, so he did not have to enable it. To confirm where the detail came from, he can ask Claude to list what it knows about him and to name the origin of each item. To see the notes directly, he can open Settings and find the memory section, where the contents can be read and edited.